Before studying from a Claude-built anatomy explorer, open several structures and check what they say against lecture notes or a textbook, then ask Claude to fix any mismatch. The check is needed because the app has two origins. Its drawings are the accurate illustrations supplied by the anatomogram package, `@ebi-gene-expression-group/anatomogram`. The descriptions of function, clinical relevance and quick facts are written by Claude, and that information panel text is the part to spot-check.